`voyage-3-large`, `voyage-3.5`, `voyage-3.5-lite`, and `voyage-code-3` are previous-generation Voyage AI text embedding models, and each has a newer counterpart. `voyage-3-large` came before `voyage-4-large`, `voyage-3.5` before `voyage-4`, `voyage-3.5-lite` before `voyage-4-lite`, and `voyage-code-3` before `voyage-code-4`. All four older models have a context length of 32,000 tokens and offer embedding dimensions of 1024 (the default), 256, 512, or 2048.